`/ip-legal:matter-workspace new <slug>`, in the ip-legal plugin of Anthropic's claude-for-legal repository, produces three files once its intake interview is finished. The skill tells Claude to write `matter.md` from its template, seed `history.md` with a single "Opened" entry, and create an empty `notes.md`. Claude is told not to auto-switch to the new matter and to ask this instead:

```
Want to switch to `<slug>` now? (`/ip-legal:matter-workspace switch <slug>`)
```